Session Report is a plugin listed in the Claude plugin marketplace on claude.com. Its job is to generate a report of Claude Code session usage, delivered as an explorable HTML document. The listing describes it as a tool to "Generate an explorable HTML report of Claude Code session usage", and its marketplace page is at claude.com/marketplace/plugins/session-report.